**Q: How does the tunnel token get into `cloudflared`, and what is it forwarding to? First time reading the MCP tunnel stack for Claude Platform.**

The token comes from the environment as `TUNNEL_TOKEN`, and the target is the `mcp-proxy` service on port 8080. These are the relevant lines from the reference Docker Compose file for MCP tunnels, a research preview feature:

```yaml
cloudflared:
  command: tunnel --no-autoupdate run --url http://localhost:8080
  environment:
    - TUNNEL_TOKEN
  network_mode: "service:mcp-proxy"
```

The URL says `localhost` rather than a service name because `network_mode: "service:mcp-proxy"` places `cloudflared` in the proxy's network namespace. With that namespace shared, `http://localhost:8080` reaches the proxy. `TUNNEL_TOKEN` is listed without a value in the file, so export it in your shell before starting the stack.